A Claude API response whose `type` is `"memory"` describes a text document in a memory store. The example of such a response carries the identifiers `id`, `memory_store_id`, and `memory_version_id`, the timestamps `created_at` and `updated_at`, the document's `path`, and the content-related fields `content`, `content_sha256`, and `content_size_bytes`. This set of fields makes up the sample 200 response of the beta Retrieve a Memory endpoint.